**Q: Putting together a triage cheat sheet for interns using the Claude API. What should they check first for a 404, and for a 401?**

For a 404 (`not_found_error`), have them proofread the model ID. A typo there yields a 404, and a valid ID looks like `claude-opus-5-6`.

For a 401 (`authentication_error`), ask where the API key lives. A key written into source code can leak and end up producing a 401. Keeping it in an environment variable avoids that:

```bash
export ANTHROPIC_API_KEY="<your key>"
```

Those are the beginner mistakes, though each code has other causes: a 404 can also mean an unknown endpoint or a model not available to your organization, and a 401 can mean a missing or revoked key.